A freelance game developer, Olu, works in long Claude Code sessions with frequent breaks for playtesting. He wants his own back-and-forth with Claude to stay cached for longer, yet he would rather not pay extra for a long cache on the other requests Claude Code makes outside that conversation.

Olu runs Claude Code on Claude Platform on AWS, the Anthropic-operated Claude API billed through AWS Marketplace. Prompt caching is automatic there, with a TTL (how long a cache entry lives) of 5 minutes by default. Setting `ENABLE_PROMPT_CACHING_1H=1` requests a 1-hour TTL, and the API bills 1-hour cache writes at a higher rate.

Claude Code also lets him choose the TTL himself. With that option, the main conversation can have one TTL while the requests Claude Code makes outside it have another, which is the split Olu is looking for.